Someone planning a schema change might ask Claude, "What's the best way to run this schema migration safely on PlanetScale?", while someone tuning a query might write, "Help me design an index strategy for this query pattern". Both requests seek design or migration advice, and both appear as sample prompts for the PlanetScale plugin in the Claude marketplace.